People-related work in the Claude Admin API is split over three resources with different method sets. Existing organization members can be listed, updated and removed through `client.beta.organization.users` (Python spelling), which shows no method for adding someone. Organization invites are created, listed and deleted through `client.beta.organization.invites`. Placing a member in a workspace is the case with a direct method, `add` on `client.beta.organization.workspaces.members`, next to `list`, `update` and `remove`.